`cache_control` is the field that marks content for prompt caching in a Claude request. For tool schemas, the Claude Academy course "Claude with Google Cloud's Vertex AI" says to add it to the last tool in the tools list, with the value `{"type": "ephemeral"}`. In Python, where `last_tool` is a copy of the final tool schema:

```python
last_tool["cache_control"] = {"type": "ephemeral"}
```

Working on a copy keeps the original tool definition unmodified.